**Q: For a benchmark analysis in skill-creator, I assume the analyzer needs the same winner and loser paths as it does after a blind comparison?**

It does not; those inputs belong to its post-hoc comparison mode. In benchmark mode, the skill-creator analyzer agent receives three parameters in its prompt. `benchmark_data_path` points to the in-progress benchmark.json that holds all run results. `skill_path` points to the skill being benchmarked. `output_path` says where to save the notes, which are written as a JSON array of strings, for example:

```json
[
  "Eval 3 shows high variance (50% ± 40%) - run 2 had an unusual failure",
  "Without-skill runs consistently fail on table extraction expectations"
]
```